**Worked example: one discovery run, two dated findings**

Suppose a marketing manager uses Brand Voice, Tribe AI's plugin for Claude Cowork, and starts brand discovery with its slash command:

```
/brand-voice:discover-brand
```

The discover-brand skill orders the search for coverage. Notion AI Search is the starting point, because it federates across connected sources and so has the broadest coverage. After it come Confluence, Google Drive, Box, SharePoint/OneDrive, Slack, Gong and Granola, with Figma at the end.

In Box, imagine that the search finds a brand book last edited two years ago. The skill focuses on the last 12 months for operational, conversational and contextual sources, but it does allow searching further back for explicit brand documents such as style guides and brand books. Finding this file is within the rule.

At the eighth stop, Granola, the skill queries meetings related to "brand", "positioning" and "messaging". It filters recent meetings for customer-facing calls, searches for strategy sessions and brand planning meetings, and seeks out meetings with marketing leads or executives. In this example it finds a weekly brand sync, the kind of recurring series that the skill says to look for. Gong is also available, so the Granola notes are cross-referenced with the Gong call transcripts.

Now suppose one set of sync notes is 15 months old and does not rank in the AUTHORITATIVE tier of source triage. The skill flags any non-AUTHORITATIVE source older than 12 months, so these notes are flagged as possibly reflecting outdated positioning.